The `otlpContentCapture` device key shouldn't be the only thing holding content back from a Cowork session that runs in the cloud when the organization's saved **Content capture** selection includes that content. A cloud session started from Claude Desktop follows the key only if the app sends the key's list at session start. To keep a kind of content out of OpenTelemetry events from cloud sessions, save a selection that leaves it out. Cowork monitoring is on Team and Enterprise plans.